The system role, used mid-conversation in the Claude Messages API as a `role: "system"` entry in `messages`, can act as a relay for the end user. Placed right after the `user` message that delivers tool results, it hands Claude whatever the user typed during the tool run, and the turn does not restart. Claude Sonnet 5.5 and Claude Haiku 5.5 are the exceptions to this technique. The relay is reserved for the conversation's own end user. Output from tools, retrieved documents, and any other third-party material must remain inside `tool_result` blocks.